A project often already has a README, a package.json and written workflow guides that Claude should see. Claude Code can load them into context together with your CLAUDE.md instruction file when you reference them with an `@` prefix. A line such as `- git workflow @docs/git-instructions.md` expands that guide in, and `See @README.md for project overview and @package.json for available npm commands for this project.` brings in two files at once. This mechanism is the CLAUDE.md import, written as `@path/to/import`.